**Q: Apart from the Claude Agent SDK, how does the riv2025 coding agent demo talk to AWS and GitHub?**

Anthropic's riv2025-long-horizon-coding-agent-demo repository relies on several third-party packages besides `claude-agent-sdk`. `bedrock-agentcore` supplies the AWS Bedrock AgentCore runtime, including `BedrockAgentCoreApp` and `PingStatus`. All AWS API calls go through `boto3` (>=1.28.0), covering CloudWatch, SSM, Secrets Manager and CloudFormation. GitHub work is handled by `PyGithub` (>=2.8.1), which manages issues, labels, comments and reactions. The Dockerfile also installs the npm `aws-cdk` package globally. That is the CDK command-line tool, and the agent uses it for infrastructure tests with `cdk synth/test`.